Each item in the `roles` list of an `auth.issuers` entry pairs a `group` with a `role` on a self-hosted Claude Managed Agents server. Valid roles are `admin`, `developer` and `user`. The group is compared exactly, or treated as a pattern where `*` covers any run of characters and `?` covers a single character. If a single sign-on caller's groups match several pairs, the highest role applies.

```yaml
roles:
  - group: platform-admins
    role: admin
  - group: "eng-*"
    role: developer
```